**`"resumption": {"type": "enabled"}` in its two forms**

`"resumption": {"type": "enabled"}` has a starting form and a continuing form in Resumable Messages, the Claude API beta. The starting form carries no token and goes on the first request of the turn, together with the `resumption-2026-10-08` beta header. The continuing form adds the token of the paused response: `{"type": "enabled", "token": "<token of the paused response>"}`. The Python SDK sends either one through `client.beta.messages.stream(...)`, with the header in `betas`.

```python
import anthropic

client = anthropic.Anthropic()

with client.beta.messages.stream(
    model="claude-opus-5-6",
    max_tokens=32768,
    messages=[{"role": "user", "content": "Write a 20,000-word guide to SQL indexes."}],
    resumption={"type": "enabled"},
    betas=["resumption-2026-10-08"],
) as stream:
    response = stream.get_final_message()
```